A workshop presenter, Ines, wants to narrate each step while the room watches. She is on Act 5 of the research-desk workshop for Claude Managed Agents (Anthropic's cwc-workshops repository) and asks the head-of-research agent:

> Look at NVDA, AMD and MU — rank them by margin durability and tell me where inventory is building.

The events arrive in this order:

1. The head reads the desk memory.
2. It calls the custom tool, and its session goes idle at `requires_action`.
3. The server fans out one analyst session per ticker.
4. The validated scorecards return as the tool result.
5. The head writes the ranked report in the same conversation.

A memory-only follow-up triggers no dispatch. Ines can also close and reopen the tab, and the conversation is still there because it never lived in the browser.